**I read that Review Session Changes in VS Code now picks up files Claude edits through Bash. I assume that works in any folder and any mode?**

It is more limited than that. Claude Code 2.1.348 added to Review Session Changes in VS Code the files that Claude changes with Bash commands, under two conditions. The session must be in auto mode or bypass permissions mode, and the feature works in Git repositories only. A folder that is not a Git repository does not get this addition, and Claude Code's changelog names no permission modes for it beyond those two.